A project manager overseeing a competitor review asks a simple question: how will anyone know the digging is done? The asset-comps skill in Anthropic's anthropics/life-sciences repository defines a stopping condition for its Research phase, with one test for the subject asset (the drug being compared) and one per threat level.

For the subject asset, efficacy, safety, and dosing and route must be researched, or those data confirmed not public. Level 1 competitors must be 100% researched with efficacy/safety data, or those data confirmed not public. At least 90% of Level 2 competitors must be researched. Level 3–4 competitors need at least to be identified with a mechanism. If the manager's list has ten Level 2 drugs, nine researched ones meet that bar. Reaching the budget in SKILL.md also ends the phase.